**Q: I've built a lot of extension systems, and my habit is to declare everything in the manifest. How much should go in a Claude Code plugin's `plugin.json`?**

Less than you are used to. The plugin-structure skill in Anthropic's plugin-dev plugin recommends a minimal manifest and says to keep `plugin.json` lean. It gives three guidelines. Specify custom paths only when necessary. Rely on auto-discovery for standard layouts, since Claude Code already scans `commands/`, `agents/` and `skills/` and loads `hooks/hooks.json` and `.mcp.json` without being told. Use inline configuration, meaning hooks or MCP servers defined directly inside `plugin.json`, only for simple cases.